**Reading the status of a newly started Claude Managed Agents server**

A brief `"status":"degraded"` just after a self-hosted Claude Managed Agents server starts can be expected, because its initial checks take a few seconds. The value to wait for is `"status":"ready"`. Two outcomes point to a problem worth troubleshooting: `degraded` that persists, and `"status":"not_ready"`. All three values come from the readiness endpoint, which the Docker Compose stack serves on port 8400:

```bash
curl -s http://127.0.0.1:8400/cma-server/readyz
```